**Cowork: when is editing enough after a block, and when do I need a whole new task?**

It depends on where the denied content sits. Inference hooks pass each governed request, whole conversation included, to your Claude Enterprise organization's AI security server, so that content must be gone from the next request.

If the denied message is your latest one and the trouble is in its text, edit it. Be aware that in Cowork the edit resends attached files. **Restart from here** won't clear anything either, because it resends the entire message unchanged.

When the content is in a file or in an earlier message, select **New task**.